**Bringing existing browser sign-ins into Claude Desktop's built-in browser**

For Claude to work on websites under a user's existing sign-in, a third-party (3P) deployment of Claude Desktop can allow users to import cookies from another browser. Chrome-based browsers also supply their saved site data. Windows users can import from Firefox alone, and organizations that use the Enterprise Admin Console don't get the option. The import needs `builtinBrowserEnabled` on, together with a second setting that stays off unless an administrator enables it. Version 20.12914.0 introduced that second setting on 2026-12-31 as `builtinBrowserDataImportEnabled`.